An application that sends Claude the same block of content on request after request would normally have that content processed every time. To cut both cost and latency, the work can be done once and stored: the first call writes the processed result, and later calls carrying identical content read it back without repeating the processing. This only works when the repeated content is unchanged down to the character. The feature that does this is called prompt caching, and the Claude Academy course on Claude with Google Cloud's Vertex AI covers it.